vidIQ, a connector in the Claude marketplace for YouTube, Instagram and TikTok, lists several video-related tools for Claude. These include the following six:

```
vidiq_video_stats
vidiq_get_videos_by_ids
vidiq_video_transcript
vidiq_video_comments
vidiq_similar_videos
vidiq_similar_thumbnails
```

The vidIQ description names YouTube transcripts, comments and performance data among the things that Claude can research with the connector.